An organization that wants to change a Google Cloud project's encryption key control while keeping its storage control untouched sends only the key parameter, because a control left out of the body is kept as it is. The reverse also works, as does sending both together. In the Claude API's beta Update Google-Managed Project Data Controls endpoint, the customer-managed encryption key control is the optional `cmek` parameter and the customer-owned storage control is the optional `storage` parameter.

```json
{ "cmek": { "type": "disabled" } }
```